**Files for the definition, code for the runs**

A community radio station's playlist assistant is defined in Python that runs at deploy time. Volunteers struggle to see what its prompt looked like last month. The recommended arrangement for Claude Managed Agents is to describe agents and environments in version-controlled files and sync them with the `ant apply` command of the `ant` CLI.

This divides the work. The CLI owns the control plane, which means creating and updating agents and environments. The station's application owns the data plane, which means starting sessions with the stored ID:

```python
import anthropic

client = anthropic.Anthropic()

def start_playlist_run(agent_id, environment_id):
    return client.beta.sessions.create(
        agent=agent_id,
        environment_id=environment_id,
        async_tools={"type": "enabled"},
    )
```

Calling `client.beta.agents.create` or `client.beta.environments.create` from the Python SDK remains available for cases where provisioning must be programmatic. Even then, the create call goes in setup, outside the request path.